**The "inline explanations" pattern**

Inline explanations is a pattern in the plugin-dev plugin's command-development skill that puts HTML comments next to the steps of a Claude Code slash command to explain why they exist. Its example is a deployment command, which also warns and asks for confirmation when a production deploy is not on the main branch.

```markdown
<!-- We check branch status to prevent deploying from wrong branch -->
Current branch: !`git branch --show-current`

<!-- Production deploys must come from main/master -->
if [ "$1" = "production" ] && [ "$(git branch --show-current)" != "main" ]; then
  ⚠️  WARNING: Not on main branch for production deploy
  This is unusual. Confirm this is intentional.
fi

<!-- Test status ensures we don't deploy broken code -->
Running tests: !`npm test`
```